Capitec Pulse, the system at the South African bank Capitec that works out why a client is calling, says nothing in cases where it cannot anticipate the problem. Group CIO Andrew Baker stated the principle as "Let's either be accurate or say nothing." The picture that Capitec Pulse assembles of a caller's likely problem is held in memory and destroyed the moment the call ends.